**Q: `availableModelsMatch` in Claude Code: what are the options, and why does mine just produce a warning?**

The setting chooses how entries in the `availableModels` allowlist match model IDs, and it takes one of two strings:

* `"prefix"`, the default: a model ID entry permits its version plus any ID that extends it with another segment.
* `"exact"`: a model ID entry permits only the version it names, so `"claude-opus-5"` permits Opus 5 but not `claude-opus-5-5`.

The warning most likely comes from where you put the key. It works only in managed settings, and Claude Code ignores it, with a warning, in user, project and local settings and in `--settings`. It also requires Claude Code v2.1.283 or later.